**`client.beta.messages.thread(...)`**

`client.beta.messages.thread(...)` creates a message thread, a beta feature of the Anthropic TypeScript SDK. A thread keeps the conversation on the server, so each request carries only the new messages and leaves out the full history. The method accepts the same params as `create()`. Creating the thread sends nothing, and the first request goes out with the first turn.

```ts
const thread = client.beta.messages.thread({
  model: 'claude-sonnet-5-6',
  max_tokens: 1024,
}); // nothing has been sent yet
```